**Finding a Claude Code session from another project**

A session started in a different project was not part of the default list in Claude Code 2.1.108 (April 14, 2026), because that release limited the initial view to sessions from the current directory. To see sessions across all projects, the user pressed `Ctrl+A`. Both the default and the shortcut belonged to the `/resume` picker.